**A typo in a tool description during a live conversation**

Someone notices a misleading sentence in the `send_email` tool's description while users are mid-chat with Claude. If those requests don't use inline tool definitions, the fix waits: open conversations keep the wording they began with, and only conversations started afterwards receive the corrected text. No content block can alter a tool under its existing name in that setup. The feature that lifts this limit is the `inline-tools-2026-09-15` beta, under which a `tool_addition` block can carry a replacement definition.